Claude's tab group in Claude in Chrome highlights the browser tabs that Claude can access. For a cross-app workflow, drag the relevant tabs into this group, for example Google Calendar and Salesforce. With both inside, Claude can read calendar attendees and look up Salesforce contacts simultaneously, with no tab switching. Claude in Chrome is available to all paid plan users.